A product manager at a bike-sharing startup receives a spreadsheet export of trip data from a partner city. He has questions about ridership, but he has never seen this data and doesn't yet know what to ask of it.

The `/explore-data` skill of Anthropic's Data Analyst plugin is suggested for exploring a new dataset for the first time. In the skill's words, the command "gives you the lay of the land before writing specific queries." It generates a data profile covering the dataset's shape, quality and patterns, and it recommends 3-5 follow-up analyses.

The usage is:

```
/explore-data <table_name or file>
```

A CSV, Excel, Parquet or JSON file works, as does a table name when a data warehouse is connected. The product manager uploads the export, reads the overview, and then writes his ridership queries.